# Briefing: what Claude Code provides before any extra hardening

An agent can take an unintended action for two reasons: prompt injection, which means instructions embedded in content it processes, and model error. Claude models are designed to resist this, with evaluation details in the system card for each deployed model, but defense in depth is still good practice. Claude Code ships with several security features that address common concerns.

**Permission rules.** For a tool call, rules settle whether it runs, gets blocked or asks for approval first. An administrator can also define rules in managed settings. Anyone writing Bash rules should know that they miss some command forms.

**Summarized web search.** Raw search content is not passed directly into the context. Claude Code summarizes the results, which lowers the risk that malicious web content injects instructions.

**Sandbox mode.** Bash commands can execute in a sandboxed environment that limits both filesystem access and network access.

## Where these features sit among the options

The built-in features are one end of a range, and hardened production architectures are the other. The hardened designs for Claude Code and Agent SDK deployments rely on isolation, credential management and network controls.

Requirements depend on the deployment. Consider two cases: one developer using Claude Code on their own laptop, and a company that processes customer data in a multi-tenant environment. Their requirements differ, and not every deployment needs maximum security. A team starts by identifying which case its deployment resembles and then selects the controls that fit.